**Q: How confident are organizations that their agent spending will pay off going forward?**

Very confident, according to the 2026 State of AI Agents Report on claude.com. In its survey, 88% agreed that their investment in AI agents was expected to deliver measurable financial impact in the future. Confidence grew with size: 79% of startups and SMBs, 87% of mid-market companies and 93% of enterprises. That is higher than the 80% who said the investment had already paid off measurably. The report concluded that organizations had moved past the proof-of-concept phase, with the conversation shifting from "should we invest?" to "how do we scale what's working?"